Resuming an interrupted reply, when streaming from the Claude Messages API, means sending Claude the text that was saved and asking Claude to continue. It takes four steps:

1. Keep the text that arrived before the interruption.
2. Send a new request containing two user messages. The first holds the user's original question. The second holds the saved text and asks Claude to continue.
3. Stream the rest of the reply.
4. Join the saved text and the resumed text into one reply.